**Q: To watch a specific MCP resource for updates I call `resources/subscribe` with its URI. Is that still the way in stateless MCP?**

That RPC is replaced. Under SEP-2575 ("Make MCP Stateless", a Final Model Context Protocol proposal created 2025-06-18), you put the URIs in `resourceSubscriptions`, a string array inside the `notifications` object of a `subscriptions/listen` request. Doing so subscribes the client to `notifications/resources/updated` for those specific resources:

```json
{
  "resourceSubscriptions": ["<resource URI>", "<another resource URI>"]
}
```

The separate boolean `resourcesListChanged` enables a different notification, `notifications/resources/list_changed`. SEP-2575 is a historical record of the accepted design, and the current MCP specification gives the authoritative requirements.